Before a plugin's commands, agents or skills can be used, Claude Code has to find and register them at startup. It reads the manifest file `.claude-plugin/plugin.json` of every enabled plugin, searches both default and custom paths for components, and parses their YAML frontmatter and configurations. Registration follows, and the last step is initialization, in which MCP servers are started and hooks are registered. Anthropic's plugin-structure skill, in its `component-patterns.md` reference, calls this five-step sequence the discovery phase.